**Help Improve Claude**

"Help Improve Claude" is a toggle in consumer Claude accounts, such as those on the Free, Pro and Max plans. It sits under Settings > Privacy and determines whether Anthropic uses the account's data for model training. Clicking its button switches it on or off. The off position has an exception: conversations that Anthropic's safety classifiers flag may still be used for trust and safety purposes, such as detecting harmful content.